**I sent no `order_by`. What order am I getting?**

*And can I add `updated_at.gte` as is? Org-wide Compliance API chat list, Claude Enterprise.*

You're getting the default, `created_at`, ascending: oldest chats first, with ties broken by `id`. Results sort ascending by whichever `order_by` field applies.

Don't add that bound on its own. Organization-wide queries need time bounds that match the sort key, so `updated_at.*` goes with `order_by=updated_at`, and `created_at.*` goes with `order_by=created_at`.

For paging, each response carries `has_more` along with `first_id` and `last_id`. Those two cursors are opaque, so pass them back unchanged: `last_id` becomes `after_id` to move toward newer chats. A cursor issued under one sort is rejected with 400 under the other.